**Why a fraud check reaches further than a coding assistant**

With Enterprise Frontier Safeguards (EFS) on Claude Platform, a fraud check could serve end customers (your own customers) who aren't eligible for EFS, while a coding assistant would be restricted to eligible ones. The gap comes from how freely people direct Claude in each. The coding assistant accepts open-ended instructions and returns open-ended output, which makes it promptable. The fraud check limits both, which makes it non-promptable. That label, the offering's classification, determines who can be served and also the number of user profiles required.